Kenji inherited a Claude apps gateway from a colleague who left the university's IT group. The server routes Claude Desktop and Claude Code traffic, and nobody has updated it in a long while. When he adds a valid Claude Desktop setting to a policy's `desktop` block in `gateway.yaml`, the gateway fails at boot, even though the spelling is correct.

The first thing to check is the Claude Code version on the gateway server. Before v2.1.232, the gateway accepted only a fixed list of 11 feature-gate keys in the `desktop` block, such as `chatTabEnabled` and `disableAutoUpdates`, and rejected every other key at boot. Before v2.1.227 the gateway was stricter still and also rejected `chatTabEnabled` and `chatAdvancedFileAnalysisEnabled`. If Kenji's server predates v2.1.232, an upgrade lifts the fixed list, although some individual keys need a still later gateway version.